**Q: Our OpenTelemetry dashboard for Claude Code jumped after a Claude Desktop update, yet nobody is using it more. Is the data wrong?**

The counting changed. On third-party deployments, Claude Desktop v19.39161.1 (December 17, 2026) changed Claude Code's OpenTelemetry data to count every billed reply, including replies that were stopped or retried. Totals can rise for that reason alone, with no increase in use.

Check how your queries treat `api_request` events. Each try now emits its own `api_request` event, so a request that was retried produces more than one. To get the total for a request, add up the events of all its tries instead of reading a single one.